"Our runbook says we get 128 parallel agents. Is that for the whole deployment?" A site reliability engineer at a game studio asked this while documenting a tool that checks translated dialogue in dozens of languages on self-hosted Claude Managed Agents.

The agents in question belong to dynamic workflows (beta), where an agent writes a script that launches many agents and the server runs it in the background. The runbook needs two qualifiers. First, 128 is a per-server number: each server runs up to 128 workflow agents at once, on top of its 128 other turns. Second, the number assumes `scheduler.max_concurrent_turns` is at its default, so the engineer should confirm that nobody changed it before quoting 128. It is also a different number from the count of agents one run can start in total, which defaults to 1,000 and can be lowered through `workflows.max_agents_per_run`.